A season average is not the basis to use when the merchant agent in Anthropic's commerce-agents repository recommends a price for specific dates. The evidence should be occupancy or sell-through pace on those very dates, and where pace gives no support for a range, that range stays untouched. Each date range or tier gets its own recommendation, shown with the driving dates or days-out number. Claude is given this guidance in the pricing-promotions skill.